An editor plug-in that suggests code as programmers type only ever makes immediate request-and-reply calls. Its maintainer wants queued bulk jobs and file uploads switched off in the plug-in's workspace while other workspaces stay as they are. Claude Platform on AWS handles this with a feature-lockdown IAM policy: a `Deny` on `aws-external-anthropic:CreateBatchInference` and `aws-external-anthropic:CreateFile`, bound to that one workspace's ARN. The pattern is the one to choose when a workspace handles Zero Data Retention (ZDR) data that must not persist server-side but still needs synchronous inference, which the policy leaves available. Two limits apply. The policy grants nothing on its own, so an Allow policy such as `AnthropicInferenceAccess` has to be attached alongside it. It also blocks creation only; other file and batch actions are not denied unless they are added to the list.